**If I accept the platform ZDR terms, does that only affect the Google Cloud project I'm using today?**

No, the reach can be much wider. On Claude Models on Google Cloud (Google managed), zero data retention (ZDR) can cover every project that's linked to your company. That includes projects linked after you accept the Platform Zero Data Retention terms, whether you link them or Anthropic does. ZDR might also reach models that your terms don't cover, and a project's own data retention setting in Google Cloud might not stop it. Treat it as one-way: you can't undo ZDR there, and your Anthropic account team might not be able to reverse it either.